Two entries sit in the log of a gym-scheduling bot. For one gym, the call that renews its Claude credentials never managed to connect. For another, the call connected and then waited without getting an answer. The developer asks whether both can simply run again tonight.

Only the first can. Under Linked billing, a feature of the Claude Platform OAuth beta, what matters is whether the customer's refresh token reached `auth.claude.com`:

* **Server not reached, including a connect timeout:** the token wasn't sent, so it can be sent again later.
* **Read timeout, meaning no answer in time:** the refresh might still be running. The token must not be sent again.

For the second gym, the bot stops refreshing and has the customer link again. A refresh replaces the token that was sent, and a replaced token arriving after 30 seconds ends the connection.